**Decision guide: which module of "Claude with Google Cloud's Vertex AI" matches your question?**

The Claude Academy course "Claude with Google Cloud's Vertex AI" groups its lessons by topic, so a specific question usually points to a specific module. Four common starting points follow.

*You have not yet sent Claude a request through Vertex AI.* Open "Accessing Claude with the API". It runs from accessing the API and Vertex AI setup to making a request, and continues with multi-turn conversations, system prompts, temperature, response streaming, controlling model output and structured data.

*Your question is about search and retrieval.* Choose "Retrieval Augmented Generation", abbreviated RAG in its lesson titles. Text chunking strategies and text embeddings come first, then the full RAG flow and a lesson on implementing it. BM25 lexical search, a multi-index RAG pipeline, reranking results and contextual retrieval complete the module.

*You want to learn about extended thinking, image support, citations or prompt caching.* All four belong to "Features of Claude". Caching receives the most attention, since the lesson on prompt caching is followed by "Rules of prompt caching" and "Prompt caching in action".

*You are working with MCP.* The letters stand for Model Context Protocol, which is also the module's name. There you will find MCP clients, defining tools with MCP, the server inspector and implementing a client. Later lessons deal with defining resources, accessing resources, defining prompts and using prompts in the client.